Two readability checks apply around the per-case table of the claude-api skill's full eval viewer. First, performance figures should be real: when every row reports zero, shown as `0` or `$0.000`, the runner omitted the field. Second, metric names in the panel above the Eval table should make sense to someone seeing them for the first time. An obscure id is replaced for the reader by setting the metric's `label`.